Java differs from the other SDKs for Claude Models on Google Cloud (Anthropic managed) in how environment settings get loaded. A Java service whose container defines the project, workspace ID, location, or base URL variables, and which relies on Application Default Credentials for its token, needs a specific call to read them:

```java
GoogleCloudBackend.fromEnv()
```